An infrastructure script at a brewery creates every encryption key on day one, in the company's usual region. Its owner wants to add one for an internal recipe-records assistant whose workspace doesn't exist yet.

With Enterprise Frontier Safeguards (EFS, in beta) on Claude Platform on AWS, an optional customer-managed key depends on the workspace, so the steps run in this order:

1. Create the workspace, because the sample key policy needs its compartment ID.
2. Create the customer-managed key in AWS KMS, in the workspace's region.
3. On the Claude Console's Data retention page, select **Organization** and register the key with Anthropic under **Encryption keys**.
4. Switch to the workspace and select the key under **Encryption key**. Only a created and registered key can be selected.

Saving attaches the key permanently and turns off some features.